**How long a failed tool ran in Claude Code**

A hook that logs tool failures may also want to record how long the tool was executing. Claude Code reports this in milliseconds and counts only execution, so waiting on a permission prompt or on `PreToolUse` hooks adds nothing to the number. Because the value is optional, a handler should allow for its absence. In `PostToolUseFailure` input it appears as `duration_ms`.